**Two companies, two routes from Claude Team to Enterprise**

Marcus is an IT manager at a logistics firm, and a friend at a startup told him that moving to Claude Enterprise took a few clicks on a web page. Marcus, however, has been negotiating an invoiced agreement with an Anthropic account executive, and he wonders whether his friend's steps apply to him.

They don't. A Claude Team organization can be upgraded to Enterprise in two ways. The self-serve flow is the one his friend used. The sales-assisted flow goes through the Anthropic sales team and is meant for organizations working with an Anthropic account executive on an invoiced or contracted agreement. The steps and the timing differ between the two, so Marcus should follow the sales-assisted flow rather than copy the self-serve steps.